Few users noticing an incident does not always make it minor. Lost, corrupted or exposed data pushes severity high regardless, and so do payments wrongly taken or wrongly missed, along with anything that carries a safety or legal edge. Claude is given this guidance as the third of four severity questions in the `incident-investigate` checklists of the claude-tag-oncall plugin, where a team's own severity levels still take precedence.